**Q: I uploaded my Claude skill without errors, but it never seems to kick in by itself. Where should I look first?**

Start with the `description` field in the skill's SKILL.md frontmatter. For a skill that never loads automatically, Anthropic's "The Complete Guide to Building Skills for Claude" gives revising that field as the fix, and it offers three checks.

First, ask whether the description is too generic; the guide says "Helps with projects" won't work. Second, see whether it includes trigger phrases that users would actually say. Third, check whether it mentions relevant file types, if file types apply to your skill. Revise the description wherever it falls short on one of these questions.